**Where's the button to take EFS access away from our organization again?**

You can't remove it yourself. To end an organization's access to Enterprise Frontier Safeguards (EFS), which is in beta on Claude Platform, contact your Anthropic account team.

It helps to know what access did and didn't change. Getting access turned on the Compliance API for your organization. It did not turn EFS on for any workspace: that is a separate step, which an Organization Admin performs per workspace in the Claude Console. If nobody has taken that step, your organization holds access while EFS remains off in all of its workspaces.